The GitHub Actions workflows in the anthropics/claude-cookbooks repository carry out five automatic checks, according to the Claude Cookbooks contributing guide. They validate notebook structure, lint code with ruff (a Python linter and formatter), test notebook execution, and check links. Claude also reviews the code and the model usage. The notebook execution test is marked as being for maintainers.